**Demographic and Health Surveys (Claude marketplace listing)**

Demographic and Health Surveys is a listing on the Claude marketplace with the subtitle "Data from The Demographic and Health Surveys Program." The listing describes it as an MCP (Model Context Protocol) integration. It enables AI tools to query the public aggregate-indicator API of The Demographic and Health Surveys (DHS) Program, a program of nationally representative household surveys on population, health, and nutrition. The data reached this way consists of aggregate indicators, not individual-level survey records.